An operations analyst, Kofi, opens a brand-new Claude chat and pastes in a year of warehouse reports as his first message. He is on a paid plan with code execution enabled, where Claude summarizes earlier messages automatically as context limits approach, so he is surprised to be told that his message will exceed the length limit for the chat.

Automatic summarization makes this length limit error rare, but it can still happen, and a very large first message is one such case. Kofi has four remedies. He can break the reports into smaller chunks and process them separately. He can summarize or extract the key sections before sending them. He can use Claude first to identify the most relevant portions of the content. He can also start a new conversation. He chooses to send the reports one quarter at a time.